**Q: My older code checks `shell_id` when Claude kills a background shell in the TypeScript Agent SDK. Is that still the field to look at, and can the same tool stop a background agent?**

Switch to `task_id`. The `TaskStop` tool stops a running background task or shell by ID, and in `TaskStopInput` the `shell_id` field is deprecated in favor of `task_id`.

```typescript
type TaskStopInput = {
  task_id?: string;
  shell_id?: string; // Deprecated: use task_id
};
```

The tool covers agents too. As of Claude Code v2.1.198, `task_id` also accepts an agent-team teammate or a named background agent, identified by either its agent ID or its name.